**QA block in the Luminance/Kira handoff summary: what fields?**

Three fields make up the QA section of the summary template in the ai-tool-handoff skill, from the corporate-legal plugin in Anthropic's claude-for-legal repository. The first is the trust level, the setting for how much review the tool's output receives, taken from `~/.claude/plugins/config/claude-for-legal/corporate-legal/CLAUDE.md`. The second is the sample size, the number of documents spot-checked. The third is the error rate, paired with one of three outcomes: Accepted, Widened sample, or Full re-review triggered.

```markdown
**Trust level:** [per `~/.claude/plugins/config/claude-for-legal/corporate-legal/CLAUDE.md`]
**Sample size:** [N] docs spot-checked
**Error rate:** [X]% — [Accepted / Widened sample / Full re-review triggered]
```